Two Claude organizations can query the same rate limit group and see different sets of model names. Nothing is wrong when that happens: each response reflects the models that the particular organization can access. A tool that manages several organizations should therefore read the mapping from each one instead of reusing a single hardcoded version. The field that varies this way is the `models` list in Claude Platform's Rate Limits API entries.